Seeing which knowledge base entry an answer came from is possible when the prompt to Claude sets a response format with a slot for it. Anthropic's IT support example shows replies labeled "1: Reset Active Directory password" and "2: Connect to VPN", each giving the entry's ID and title. The template requesting this is `<response><kb_entry>Knowledge base entry used</kb_entry><answer>Your response</answer></response>`, where `<kb_entry>` identifies the entry and `<answer>` carries the reply to the user.